RFC 9162 (https://www.rfc-editor.org/rfc/rfc9162) defines the Merkle tree, inclusion proof and consistency proof algorithms used by the Access Transparency transparency log. This log is in beta, and organizations read it through Anthropic's Compliance API. An inclusion proof shows that a given event is committed in the log by reproducing the signed root hash. A consistency proof shows that the current log still extends an earlier checkpoint, the signed statement that committed to the entries present at that time.